At a craft brewery's online shop, the routing script searches Claude's whole reply for words like "refund" to choose an assignee. A reply that merely mentions a past refund sends the ticket to the wrong person.

The fix starts in the Claude API prompt: ask for a one-sentence summary in `<summary>` tags and the category label in `<intent>` tags. Because each part sits in its own XML tags, regular expressions can extract them separately. In Python, with `summary_and_intent` holding the text of Claude's response:

```python
import re

summary_match = re.search(r"<summary>(.*?)</summary>", summary_and_intent, re.DOTALL)
summary = summary_match.group(1).strip() if summary_match else ""

intent_match = re.search(r"<intent>(.*?)</intent>", summary_and_intent, re.DOTALL)
intent = intent_match.group(1).strip() if intent_match else ""
```

The script can then act on each part on its own. It uses only `intent` to decide who gets the ticket, so the summary's wording no longer affects the assignment.